**Returning text from a Go tool**

Sending a computed value back as text from a tool in the Claude Go SDK's beta tool runner, the helper that automates tool calls, starts with formatting it as a string. That string becomes the `Text` of an `&anthropic.BetaTextBlockParam`. The handler function, whose parameters are a context and an input struct, then returns two values: a `nil` error in second position and, first, the block placed in the `OfText` field of `anthropic.BetaToolResultBlockParamContentUnion`.

```go
type CalculateSumInput struct {
	A int `json:"a" jsonschema:"required,description=First number"`
	B int `json:"b" jsonschema:"required,description=Second number"`
}

handler := func(ctx context.Context, input CalculateSumInput) (anthropic.BetaToolResultBlockParamContentUnion, error) {
	return anthropic.BetaToolResultBlockParamContentUnion{
		OfText: &anthropic.BetaTextBlockParam{Text: fmt.Sprintf("%d", input.A+input.B)},
	}, nil
}
```